**Does the direct path in `cma-dispatcher` draw from my warm pool too? And can I use claims on `v1alpha1`?**

No to both. The claim path (`-claim-mode sandbox_claim`) exists on Kubernetes Agent Sandbox `v1beta1` alone; there `cma-dispatcher` creates a SandboxClaim naming `spec.warmPoolRef` for each CMA session.

The direct path (`-claim-mode direct`) uses no warm pool. The dispatcher creates a running Sandbox from the template with `shutdownPolicy: Retain`, and the pod's fetch container, which collects the work item, reads a fresh nonce Secret owned by that Sandbox. Because no claim exists, the Sandbox carries the same `anthropic.com/session-id` and handoff annotations a claim would, and the dispatcher's loop treats it as its own session handle.